**Replies attached to the wrong tickets**

Leila builds tooling for a help desk. After a bulk run with Claude, her script paired the first result with the first ticket, the second with the second, and so on. Several customers' tickets ended up with drafts meant for someone else.

In the Message Batches API (beta endpoint `POST /v1/messages/batches`), results may be given out of request order, so position is unreliable. Each request carries a `custom_id`, an identifier the developer provides, and Leila should match results to tickets by it. The value must be unique within the batch and must match `^[a-zA-Z0-9_-]{1,64}$`: 1 to 64 letters, digits, underscores or hyphens. Her ticket label `#4812/billing` contains disallowed characters, so she converts it:

```json
{"custom_id": "ticket-4812_billing"}
```